**Taking Claude Code output out of the terminal**

Sometimes only the latest answer is needed, ready to paste somewhere else; at other times the entire exchange should be saved. Claude Code covers both cases without selecting text in the terminal by hand. Saving the full conversation as a file is the job of `/export`. Placing just the most recent response on the clipboard is the job of `/copy`.